**Finance wants a monthly spend pull from Claude Platform on AWS. I planned to limit the job's role to our production workspace ARN. Will that work?**

A workspace ARN won't do anything on these permissions. The Usage and Cost Analytics API is authorized by two IAM actions in the `aws-external-anthropic` namespace, and both are account-scoped, so the policy statement has to use `Resource: "*"`.

```text
GET /v1/organizations/analytics/usage   ListAccountUsage
GET /v1/organizations/analytics/cost    ListAccountCost
```

Each action authorizes one route. A job that only calls the cost route needs `aws-external-anthropic:ListAccountCost`. If it reads usage as well, add `aws-external-anthropic:ListAccountUsage` to the same statement, keeping the resource as `"*"`.